Eve Legal, a Claude-based platform for plaintiff-side law firms, is credited with several results in Anthropic's case study. Firms on Eve settled cases up to 60 days faster, ran case life cycles 50% faster, and increased settlement values by up to 30%. They took on up to 30 additional cases per lawyer per year across personal injury, immigration, and labor and employment. The platform processed more than 12.5 million documents a month.